# Decision Guide: When the Analytics Platform Pushes Back in /pre-meeting

The `/pre-meeting` skill of Anthropic's Claude for Financial Advisors plugin can save a household's holdings to a portfolio analytics platform, such as BlackRock Advisor Center, and run analytics on them. The skill prescribes a response for each of four kinds of trouble.

**The security search itself fails.** The platform refuses it or returns an error in place of resolutions. No position can be keyed, so there is nothing to build. Claude should not ask for permission to save, not even as an offer that waits for the search to work. It continues as for a failed write, and its closing chat message names the failed search as the reason the analytics are out.

**The search works, but some positions return `ambiguous` or `none`.** The analytics still run. Claude asks one question covering all such positions, with each value and their total, and the advisor names proxies or excludes them. Excluded positions are named in the Data Note.

**The write is rejected.** Platforms impose constraints such as concentration limits, minimum holdings and identifier formats, and real positions may not fit them. Claude must not drop a position, merge holdings, adjust a weight or substitute a proxy the advisor didn't name in order to get through. It reports the failure in Portfolio Review with whatever reason the platform gave, skips the analytics for this prep and keeps the performance and drift data from the portfolio data system. It does not restate the platform's limits, because the platform enforces and changes them and a copy can only drift toward being wrong.

**One account is rejected, not the whole household.** Claude offers to leave that account out with the total visibly adjusted and analyze the rest. The advisor decides, and the account is never reshaped.